**`workflows` left out of a `multiagent_20261001` block**

`workflows` controls dynamic workflows (background runs of many agents) for a Claude Managed Agents (beta) agent, and its absence means "on". Compare two values of the `multiagent` field:

```json
{"type": "multiagent_20261001"}
```

```json
{"type": "multiagent_20261001", "workflows": {"type": "disabled"}}
```

The first agent can start workflow runs, since the feature is enabled by default on this type. The second cannot. Writing the member out with `"disabled"` is the only way to switch the feature off.